**Specifying data destinations and human review in the create parameter**

Where a Workspace's retained inference data and transcript copies go, and whether Anthropic's human review applies, are stated together in one object of the beta Workspaces API on the Claude platform. Null is not an allowed value for any member of it, so leaving a member out is the correct alternative. The create version of this object is called `BetaInferenceDataPrivacyCreateParam`.